**My colleague saved a skill with a PowerPoint template in it, but my older Claude Desktop refuses the same skill. What's different?**

Check your app version first. With skill scanning on in Claude Desktop on third-party (3P), versions before 20.3155.0 don't save a skill that contains files the scan can't open. That group covers compiled programs, Word, Excel, and PowerPoint files, databases, and archives such as `.tar.gz`, so a PowerPoint template is enough to block the save. In Claude Desktop 20.3155.0 or later, the app saves a skill with these files, which would explain your colleague's result. The newer versions still can't open them during the scan, so their contents go unchecked.